# Risk register for an agent that uses vault credentials on Claude Managed Agents

This register covers an agent that calls a third-party API with an `environment_variable` credential. With that credential type the sandbox sees an opaque placeholder, and the real secret is substituted when the request leaves.

**Risk: the agent does something unintended with the key.** Whatever the key permits, the agent is able to do. Mitigation: issue a key limited to the permissions the task requires, which shrinks the blast radius of unexpected behavior.

**Risk: the secret is substituted more widely than needed.** Request bodies are often built from content that the agent is handling. Mitigation: if the service reads its key from a header, update the credential's `injection_location` with `{"body": false}`. That setting is editable in place. The credential's `secret_name` is not, and changing it means archiving and recreating.

**Risk: a teammate attaches or reads the vault.** Vaults belong to the API workspace. Any member whose role is developer or higher may create vaults, attach them and view their metadata. Nobody can read the secret back, since secrets are write-only, but plan for the fact that attachment is open to all of those members.

**Risk: a wrong secret goes unnoticed.** Nothing checks the value when it is stored. It fails at session runtime with an authentication or downstream error, and the session carries on. Mitigation: watch for the emitted error.

**Risk: a move to self-hosted sandboxes.** `environment_variable` credentials depend on Anthropic-managed egress and are not supported there. Treat such a move as a redesign of this credential.